Suppose a Claude API response opens with a long stretch of thinking and then begins a tool call. The application can do nothing with the response until that call starts, and no display setting for thinking moves the moment ahead of the end of the thinking. Time to first token was reached back when the thinking began, possibly many seconds earlier. The later moment, when opening text or a starting tool call finally arrives, is captured by time to first visible output.